**Q: Does Anthropic have something for law school clinics to use when a new client walks in?**

Yes. The legal-clinic plugin, in Anthropic's GitHub repository anthropics/claude-for-legal, is built for law school clinics and includes a skill called client-intake. A student invokes it with this command, optionally adding a practice area hint as the argument:

```
/legal-clinic:client-intake
```

The skill runs a structured intake with four elements: practice-area templates, cross-area issue spotting (noticing legal problems outside the area the intake started in), conflict flags and triage classification. Its description names three occasions for use: starting a new client intake, running an intake interview, or writing up a new client's situation.